Counting 1, 2, 3 is not how a client advances through a Claude Managed Agents (beta) list. Each response supplies the value for the following request, and the client hands it back unchanged. Going forward, that value is the response's `next_page`, and a `null` there marks the end of the results. Going backward, on an endpoint that supports it (currently only `GET /v1/sessions`), the value is `prev_page`. Either one is sent in the same query parameter, an opaque cursor named `page`.